**Q: Since MCP is a standard, I assumed I can take the tool definitions from my MCP server and hand them straight to Claude on Amazon Bedrock. Any reason that wouldn't work?**

That assumption has a catch. Model Context Protocol (MCP) tool definitions don't exactly match what Claude expects on Amazon Bedrock. The MCP spec has its own format for tool schemas, and that format differs slightly from the one Bedrock requires.

The tools that your MCP client lists therefore need to be converted before they are sent to Claude through Bedrock. In the project for the Claude Academy course "Claude with Amazon Bedrock", this step is already written: the `to_bedrock_tools` function in `core/bedrock.py` performs the conversion automatically.